Converting timestamps in their heads has become routine for the Tokyo team behind a train-delay notification app. Alert emails about risky agent sessions list times in UTC, and the daily review follows a UTC clock too. One developer keeps a conversion table taped to his monitor.

Self-hosted Claude Managed Agents has a setting for this. `console.timezone` (environment variable `CMA_CONSOLE__TIMEZONE`) takes an IANA time zone name and defaults to `UTC`. It sets the zone for two things: the daily check of risk detection, the feature that reviews sessions and flags risky ones, and the times shown in emails. By default that check runs at 6:00 AM UTC.

```yaml
console:
  timezone: Asia/Tokyo
```

If the settings file already has a `console` section, add the key there. On Docker Compose and Kubernetes, use the file instead of the variable, and apply the change afterward.